`"inferenceCredential"` is a `credentialKind` value for a `url` plugin marketplace in Claude Desktop on 3P. It makes a marketplace on the organization's inference gateway or bootstrap server private to signed-in members, with no separate credential. Claude Desktop sends a credential only to those two origins. The gateway receives the same `Authorization` bearer that inference uses, and an API key sent as `x-api-key` doesn't work. The bootstrap server receives the bootstrap sign-in token or the `bootstrapHeaders` and `bootstrapHeadersHelper` headers. If there is no credential to send, Claude Desktop makes no request, and the diagnostic report says why.